**Canto's north star**

Canto's north star, as CEO Wain Kellum described it, is an agentic operating model, one organized around AI agents, that does two things: it gives customers an extraordinary experience, and it generates more than enough to fund what the company builds next. Kellum stated this goal in Anthropic's "Voice of the CEO" interview about how the digital asset management company rebuilt its operations around agents running on Claude.